**Q: One of our developers will be cut off from Anthropic's servers for a few days. I figured Claude Code would keep enforcing the last policy it downloaded. True?**

Don't count on it, because you should plan for cached server-managed settings to expire 24 hours after the last successful fetch. If the startup fetch fails after expiry, a developer on a saved Team or Enterprise claude.ai login usually can't start a session at all.

A session that does start can run without server-managed settings, and the warning then says that no remote policy applies. To have Claude Code exit instead of running that way, set `forceRemoteSettingsRefresh`.